**Troubleshooting: a Python client stops following a Claude Managed Agents session too early**

*Symptom: the loop exits with no exception, but the agent had not finished.*
An event stream from `client.beta.sessions.events.stream` can end cleanly in the middle of a turn, and it can fail outright. Falling out of `for event in stream` says nothing about whether the turn is done. Reopen the stream, and repeat until the status event that ends the turn has been read.

*Symptom: the client quits while the session is waiting for an answer.*
Look for a loop that breaks on every `session.status_idle`. When `event.stop_reason.type` is `requires_action`, the session needs something from the client and streaming must continue. The correct exits are these:

```python
if event.type == "session.status_idle":
    if event.stop_reason.type != "requires_action":
        break
elif event.type == "session.status_terminated":
    break
```

*Symptom: the first events of a turn never show up.*
The message was probably sent before the stream was opened. Enter `with client.beta.sessions.events.stream(session_id=session.id) as stream:` first, call `client.beta.sessions.events.send` with the `user.message` inside that block, and iterate afterward.

*Symptom: custom tools stop being executed partway through the turn.*
This affects clients using the session tool runner, the SDK helper created by `client.beta.sessions.events.tool_runner`. The runner reconnects, but it lives only as long as the event loop you run beside it, and it is stopped when that loop returns. If your loop returns on a dropped stream, tool execution ends with it. That loop, which also sends the `user.message`, needs its own reconnection until the turn is over.

*Symptom: the runner is active, yet no agent text or approvals appear.*
The runner neither displays messages nor sends tool confirmations. Both tasks stay in your loop.